A city library's interlibrary-loan agent has a receiver that answers 400 to any notification it doesn't recognize, and the developer isn't sure that an uninteresting event should count as an error.

Anthropic's sample Python webhook handler for Claude Managed Agents self-hosted workers (beta) treats such an event as a success with nothing to do. After verifying the delivery with `client.beta.webhooks.unwrap()`, it inspects `event.data.type`:

```python
if event.data.type != "session.status_run_started":
    return {"status": "ignored"}, 200
```

Only `session.status_run_started` starts the worker, which drains the queue and runs each claimed work item. The other 200 response, `{"status": "ok"}`, comes after that queued work finishes rather than at the moment it begins. The response body therefore separates the two successful cases: `ignored` means no work was started, and `ok` means the queued work has finished.